**One certificate per route, or a wildcard?**

*I'm exposing several MCP servers through one tunnel and issuing the server certificate myself. Which names go in it?*

A single wildcard handles them all. With MCP tunnels on Claude Platform (research preview), the proxy's server certificate needs a DNS name in its Subject Alternative Name (SAN) that matches `<route>.<tunnel-domain>`, meaning the route's subdomain followed by the tunnel's base domain.

For a route called `wiki`, the name to match is `wiki.<tunnel-domain>`. A SAN of `*.<tunnel-domain>` matches that name and those of all your other routes. The setup component takes the wildcard approach in the server certificate that it generates automatically.